Before building the flashcard generator for his language-school website, a .NET developer wants proof that his program can ask Claude one thing and get a reply.

The smallest useful call in the Anthropic C# SDK is a message request. It is described by a `MessageCreateParams` object from `Anthropic.Models.Messages`, which names the model, caps the output with `MaxTokens`, and lists the conversation in `Messages`. A user turn is a `UserMessageParam`.

```csharp
using Anthropic;
using Anthropic.Models.Messages;

AnthropicClient client = new();

var parameters = new MessageCreateParams
{
    Model = "claude-opus-5-6",
    MaxTokens = 16000,
    Messages = [new UserMessageParam { Content = "What is the capital of France?" }]
};
var response = await client.Messages.Create(parameters);
```

`client.Messages.Create` is asynchronous, so it is awaited. Once this test question to Claude Opus 5.6 comes back, he can swap the `Content` string for a real flashcard prompt.